# Review comments on an onboarding note about a Claude plugin

A teammate drafted this note for colleagues who are adding a Claude plugin:

> 1. The plugin's skills connect Claude to our tracker.
> 2. Skills won't load until you connect the connectors.
> 3. "Not added" means the plugin failed to install.
> 4. Every connector works in chat, Cowork, and Claude Code.

**Line 1 mixes up two components.** Skills are instructions that Claude follows when a task matches, like a team's weekly report process. Access to an external tool or data source, such as the tracker, comes from an MCP connector.

**Line 2 is wrong about loading.** A plugin's skills load with or without a connection. What's missing is access: a skill that uses a connector's service can't reach it before the connector shows **Connected**. Suggested text: "Connect the connector before you run a skill or command that uses it."

**Line 3 misreads the label.** **Not added** and **Not connected** are connector states, meaning that the connector isn't on your account yet or that you haven't connected it. Tell readers to open the plugin from `claude.ai/customize/plugins/yours`, look under **Connectors**, and add or connect it from that page. On Team and Enterprise plans, an Owner adds it for the organization. **Connected** means it's already connected on their account.

**Line 4 omits an exception.** Skills, commands, and MCP connectors do work across the three apps, but a local connector doesn't work in chat. It runs a program on a machine, such as your computer or one in the cloud, rather than reaching a service over the internet. Use it in Claude Code or in a Cowork session on your computer in the desktop app. The plugin's page marks it **Runs in each session** or lists it separately.